The meal plan example in Anthropic's "Building with the Claude API" course includes a measured result for clear and direct prompting. After the opening line changed from "What should this person eat?" to "Generate a one-day meal plan for an athlete that meets their dietary restrictions," the evaluation score rose from 2.32 to 3.92. That gain came from restructuring the first line alone, and the figures apply to this one example.